**Turning a Claude Tag allow rule into a block rule**

Refusing requests that a Bundle Domain (a network rule of a Claude Tag Bundle) currently lets through means switching its type from `"allow"` to `"block"`. That switch cannot be sent alone: the same request needs `ports`, `methods`, and `path_patterns` inside `match`. The same condition holds when going from block to allow.

```json
{
  "action": {"type": "block"},
  "match": {"ports": null, "methods": null, "path_patterns": null}
}
```

The field that carries the allow-or-block choice is `action`, in the body of the Claude API's beta Update Bundle Domain endpoint.